Calls from a print shop's job-queue assistant stop at the proxy with this line:

```
IP validation failed: 203.0.113.9 is not a private address
```

The shop uses an MCP tunnel on Claude Platform, a research preview feature. The message says the upstream MCP server's hostname resolved outside the RFC1918 private ranges, the only ones the proxy dials by default as protection against SSRF (server-side request forgery).

First the developer confirms that the address really belongs to the job-queue server. If it is legitimate, the narrowest covering CIDR block goes into `upstream.allowed_ips` in `config/mcp-proxy.yaml`. The setting replaces the default, so private ranges used by other upstream servers must be listed too:

```yaml
upstream:
  allowed_ips:
    - 203.0.113.9/32   # job-queue server
    - 10.0.0.0/8       # the shop's other MCP servers
```